`_template/README.md` in the anthropics/claude-code-playground repository is the model for the `README.md` that every entry carries. An entry's README covers what it shows, a demo, how it was built, how to run it and its limitations. The part on how it was built names which publicly available model was used, the prompts, and what did not work. Before being added, an entry goes through the pre-flight checklist in `_template/PREFLIGHT.md`.